Customers keep opening tickets for questions that are already answered in published articles, and the knowledge manager at a software firm suspects that her search box is the weak point. Coinbase, the cryptocurrency exchange, applied Claude to this part of support. According to Anthropic's case study, Coinbase's help center search uses Claude for two things: enhancing the relevance of results and generating concise answers. The material it draws on is Coinbase's existing knowledge bases and customer data. Anthropic lists significant improvements in search relevance for the AI-powered help center among the results Coinbase saw, which is the measure closest to the knowledge manager's problem.